**Q: I'm new to the Anthropic Python SDK. Could someone show me a complete call that gets quicker output from Claude Opus 5.5?**

Use fast mode, which runs the same model with higher output tokens per second at premium pricing. In Python you pass `speed="fast"` directly to `client.messages.create`, alongside `model`, `max_tokens` and `messages`:

```python
client = anthropic.Anthropic()

response = client.messages.create(
    model="claude-opus-5-5",
    max_tokens=4096,
    speed="fast",
    messages=[
        {"role": "user", "content": "Refactor this module to use dependency injection"}
    ],
)

for block in response.content:
    if block.type == "text":
        print(block.text)
```

The reply comes back as a list of content blocks in `response.content`. The loop keeps the blocks whose `type` is `"text"` and prints their text. This form doesn't apply on Microsoft Foundry, where you leave `speed` out and use a `claude-opus-5-5-fast` deployment.